An engineer who wants to know how the OAuth client credentials flow was originally proposed for Model Context Protocol (MCP) authorization can find the accepted design in a Final, Standards Track proposal written by Darin McAdams and dated 2025-07-23. That proposal is SEP-1046, "Support OAuth client credentials flow in authorization". Because it records the design at the moment of acceptance, it does not track later protocol changes. What an implementation must do today is defined by the current MCP specification and its changelog.